Blank files intimidate a high school teacher who is learning to program in the evenings. If a tool simply said "now write this part," she would not know where the code should go or what she was choosing between. The Learning Output Style plugin for Claude Code, which has Claude ask the user for code contributions, prepares the ground before each request. Claude sets up the file context with function signatures, the lines that declare a function's name and inputs, so the place for her code already exists. Claude also explains the trade-offs involved in the decision. When she is asked to contribute, she therefore starts with a prepared file, a signature to fill in and an account of what the choice involves, and she writes her code from there.